**`on_draw` in the GTK with Cairo example for Zoom video**

`on_draw` is the draw handler of `GtkVideoRenderer`, the GTK with Cairo example in the Zoom plugin's Video SDK Linux guide. It builds a Cairo surface from the RGB buffer with `cairo_image_surface_create_for_data`, using `CAIRO_FORMAT_RGB24` and a stride from `cairo_format_stride_for_width`. Next it scales to the widget's allocated size with `cairo_scale`, paints through `cairo_set_source_surface` and `cairo_paint`, and destroys the surface.

```cpp
cairo_surface_t* surface = cairo_image_surface_create_for_data(
    rgb_buffer_,
    CAIRO_FORMAT_RGB24,
    width_, height_,
    cairo_format_stride_for_width(CAIRO_FORMAT_RGB24, width_)
);
```